**Two engineers read a week of preserved-thinking breaks**

Priya and Tomas maintain a writing assistant on Claude Opus 5.5 through the Claude API. The model's prefix check fails when content before a replayed `thinking` block has changed.

**Tomas:** The diagnosis headers show `tail_kept`, `compaction_summary`, and some `unknown` with `kind=blocks_replaced`. Do we have three bugs?

**Priya:** Possibly one. We summarize old turns and keep the tail, and for that shape the pattern word depends on how much was removed. Group by kind, `blocks_removed` or `blocks_replaced`, and read the attribution lines from `prefix_diff.py`.

**Tomas:** What can replace it?

**Priya:** Server-side compaction or context editing. Or simple compaction: a summary, the new turn, nothing older. Or we keep trimming and give up the retained turns' thinking, with a deterministic, recorded strip or with the `drop_block` mode. Those two have the same effect. We measure it, and we never strip in the middle of a tool round.

**Tomas:** The remaining break is `first_message_rewritten`.

**Priya:** Our opening user message is rebuilt from live state: environment, instructions, the session date. It reports as `blocks_modified` or `blocks_removed`. We announce context once, freeze it, and append a message describing each later delta.

**Tomas:** The opening message also embeds saved memory. I'll just lift it out.

**Priya:** Not from running conversations. Moving text out of the opening message is the same break. For placement, ask who controls the file. A system message is only for a file that we alone control. A file the user expects Claude to follow can sit in a user message. Files or stored memory they wouldn't expect Claude to trust go only in a `tool_result` block, starting with the first version.